A fishing-charter booking service is about to point Claude at a new captains' Slack channel. The developer has reviewed the Terraform files line by line and believes they capture everything worth carrying over.

They may not. Changing `slack` on a Claude Tag `anthropic_beta_claude_tag_slack_channel` resource removes the old channel permanently, and some configuration never appears in Terraform. Before applying, open the old channel in claude.ai and note what is there, such as its list of plugins. The new channel receives none of that, and it doesn't receive the old sessions or memory either.

Export any transcripts the team has to keep before the apply as well. Transcripts name the channel by its agent ID, so look for that identifier. The Claude Tag API is a beta feature restricted to Claude Enterprise organizations.